Ines is debugging a price-monitoring workflow for an online bookshop. A click landed on the wrong button, and before changing anything she wants to know where the request came from: did the model ask for that click itself, or did something else issue it for the model?

Browser tool use blocks in the Claude Messages API record this in the `caller` field, whose type is `ToolUseCaller`. It indicates which party invoked the tool call, and there are two possibilities: the model directly, or a server tool acting on the model's behalf. The field appears on the blocks for browser tools such as `left_click`, `left_click_drag`, `left_mouse_down`, `left_mouse_up` and `list_tabs`, next to `id`, `input`, `name` and `toolset_name: "browser"`. Ines can look at `caller` on the `BrowserLeftClickToolUseBlock` for the stray click to see which of the two issued it.